**My understanding is that the spArxx.io connector runs on MCP, so I can handle timestamps inside a chat without opening another app. Is that right?**

That's right. The spArxx.io connector, a blockchain timestamping tool in the Claude marketplace, is built on MCP, which spArxx.io describes as the same open standard Claude uses for secure, authenticated tool access. Through it, your AI can register timestamps, check your balance, retrieve receipts and verify blockchain anchors in the middle of a conversation, with no switching between apps. One condition applies: connecting gives the AI access to the tools, but a human still has to provision the spArxx.io account behind the connection.